Send-before-stream is an ordering bug in clients of Claude Managed Agents. The client posts the kickoff event, the first event that sets the agent working, and only afterwards opens the session's server-sent events (SSE) stream. The agent may process the kickoff and emit its first events during that gap, when no consumer is attached, and the client misses them. Reversing the two calls removes the race: always open the stream, and send the kickoff once the stream is open.